A freight-quoting service wraps each Claude call in a hand-written loop that tries three times on any failure. During a brief network problem, the developer counts far more outgoing requests than the loop should produce.

The loop is stacked on behavior that the Anthropic TypeScript SDK (`@anthropic-ai/sdk`) already has. By default, the SDK retries certain errors up to two times, for three attempts in all. The retried failures are:

* connection errors
* timeouts
* 408 Request Timeout
* 409 Conflict
* 429 Too Many Requests
* 5xx server errors

Each pass through the custom loop can therefore become three attempts, so three passes can send nine. For these kinds of failure, the quoting service can remove its loop and call `client.messages.create()` once. If three attempts is the wrong number, the `maxRetries` option changes it on the client or on a single request.